Infrastructure engineers prefer command-line tools while product engineers want assistance inside their editors, so forcing everyone into one tool would leave productivity on the table. On that reasoning, reported in Anthropic's customer case study of its Claude Code rollout, one company enabled six different AI coding assistants and, when the study was written, had not begun consolidating them. Scott MacVicar described the approach as "going broad"; he leads developer infrastructure at the company in question, Stripe.